**Removing a tool call's parameters along with its result**

A tool use in a Claude API conversation has two parts that take up context: the input parameters Claude sent to the tool and the result that came back. Tool clearing through context editing, a beta feature, targets older results. To make it also drop the input parameters of those calls, set the `clear_tool_inputs` option on the `clear_tool_uses` edit. Context editing is turned on with the beta `context-management-2025-06-27`.